# Design note: building a Claude Code mod on the early October 2026 releases

Claude Mods arrived in Claude Code 2.1.287 (October 1, 2026), which let plugins modify deeper behavior. This note covers a planned mod that reacts to highlighted text and tracks agents, and it records which release supplied each piece.

**Reading the selection.** Claude Code 2.1.288 (October 2, 2026) added this call for mods:

```
$.ui.selection()
```

It returns the text that the user last selected in fullscreen mode. When the selection lies within one transcript row, it also returns that row. The mod should count on the row only in that case, so a selection that spans several rows has to be handled from the text.

**Tracking agents.** Version 2.1.289 (October 3, 2026) made three additions:

- `agent.spawn` for teammates
- one agent id across plugin hook events
- idle and waiting states in `$.agent.list()`

The single id lets the mod match different hook events to the same agent. The two new states let it show which agents are idle and which are waiting.

**Distribution.** `plugin-authoring` is a skill built into Claude Code. Version 2.1.290 (October 5, 2026) improved it so that Claude gives the one command another person runs to install a mod you made, and writes that command in a README's install section.

**Minimum versions.** The selection feature needs 2.1.288 and the agent features need 2.1.289, so a mod that uses both needs 2.1.289 or later. The author needs 2.1.290 to get the install command from the skill.